**Q: Our MCP servers use enterprise-managed auth. Can I log in once with mcpdo, and can I just pass `--ema` with a URL?**

You can log in once, but `--ema` won't work with a URL. For enterprise-managed authorization (EMA), `mcpdo`, the experimental MCP Inspector connection client, provides `auth/ema-login`, `auth/ema-status` and `auth/ema-logout`. Sign in to the identity provider (IdP) once, and EMA servers then connect silently.

```bash
mcpdo auth/ema-login
mcpdo connect my-server --ema
```

`--ema` treats a catalog entry as enterprise-managed for that connect, overriding the entry's `oauth.enterpriseManaged` setting. It needs the entry's OAuth client ID and secret, which is why it cannot be used with an ad-hoc target.